**Q: I've finished typing out the Python weather server from the MCP tutorial. What command launches it, and what happens after that?**

Run it with `uv`, the tool the tutorial uses to set up the Python project and environment:

```bash
uv run weather.py
```

Once started, the server listens for messages from Model Context Protocol (MCP) hosts, the applications that a server is connected to. Claude for Desktop is the host the tutorial tests with. To try the `get_alerts` and `get_forecast` tools there, register the server under `mcpServers` in `claude_desktop_config.json`, so that Claude for Desktop knows how to launch it. The server needs Python 3.11 or higher and the Python MCP SDK 2.4.0 or higher.